A refused JWT bearer grant in Claude Tag is explained by your authorization server's own error, not by Claude. The grant is the request that trades Claude's identity token for an access token at your token endpoint, and any non-`2xx` response counts as a refusal. Claude sees only that the request failed. The `error_description` in your OAuth 2.0 response is never shown to anyone, so log the reason on the server and read it there when you investigate.